Nadia, a caterer, is rushing to get a proposal out and never said how she likes her documents delivered. She does not want a setup question to hold her up.

The document format file in Anthropic's Small Business plugin covers an unset preference. When a governed skill such as `proposal-builder` runs without one, the file tells Claude to ask once, briefly: "Quick one — want this as a page here, a Word doc, a Notion or Canva page, or does it depend?"

The answer is to be stored as the `Output preference` line in the `## Business context` block, so the question is never asked again. The deliverable is not blocked on it. If Nadia is mid-task and would rather answer later, that run defaults to an HTML artifact, the plugin's styled page, and her proposal goes ahead.